The spring Claude SMB Tour was where Anthropic heard from more than 1,000 small business owners in 10 cities about what they wanted Claude to take on next. About a third asked for help growing the business, meaning generating leads, answering inbound inquiries and writing proposals. Many also wanted day-to-day reporting handled for them. Anthropic says it built the new release of Claude for Small Business, its set of connectors and workflows for owners, around those requests.